Rather than reading logs yourself when a Claude Code configuration misbehaves, you can have Claude do the diagnosis. One command switches on debug logging for the session you are in and asks Claude to work out the cause from two inputs, the resulting log output and the settings paths. That command is `/debug [issue]`, with the issue written after the command name.